**I've been running Cowork web tasks through the Claude in Chrome extension for a while. Will the built-in browser take over now and change my setup?**

Your setup stays as it is. If you already use Claude in Chrome, the extension that lets Claude work in your own Chrome browser, it remains your default for web tasks in Claude Cowork.

The built-in browser, which runs in the side panel of the Claude Desktop app, is what Claude uses for people who don't have the extension or who are new to browser use in Cowork, once it's available to them. To try it yourself, change **Preferred browser** under **Settings > Cowork** in Claude Desktop.